**Troubleshooting: vaulted secrets that fail to arrive, or arrive where they shouldn't, in Claude Managed Agents**

A vault is the store where Anthropic keeps credentials for Managed Agents sessions. An `environment_variable` credential in it appears to sandbox code as an opaque placeholder that is replaced on the way out. Three symptoms trace back to the rules of that replacement.

**A `curl` call to a webhook URL is rejected.** Check whether the secret is part of the URL path. Substitution applies to request headers and body, and a path is never rewritten. Slack incoming-webhook URLs are the standard case and cannot be vaulted at all. Switch to header-based auth; for Slack, that means sending a bot token in `Authorization` to `chat.postMessage`.

**The real key shows up in the agent's tool output.** Vaulted credentials are never put in the sandbox, and neither the agent's code nor a prompt injection can read them directly, since Anthropic-side proxies add them only after a request departs. Look instead at what the remote service returned. Responses come back unredacted, so a debugging endpoint that echoes request headers will deliver the key to the sandbox. Remove that host and allow only hosts you trust.

**The credential has no effect on a self-hosted sandbox.** `environment_variable` credentials are not yet supported there. Register a custom tool for the call. When the agent emits an allowed `agent.custom_tool_use` event, your orchestrator performs the request with the credential it already holds and sends `user.custom_tool_result` back on the same authenticated event stream. The secret stays out of the sandbox, and you open no public endpoint.